**Q: I was two hours into a long Claude Code session, got impatient, and flipped on fast mode. The next turn was pricey! What happened, and when should I have enabled it?**

Fast mode and standard speed don't share a prompt cache. Whatever was cached at one speed is unavailable to the next request after you turn fast mode on or off.

The first activation in a conversation is what you paid for: everything in the conversation up to that point gets billed as a cache write (the charge for storing content in the cache) at fast mode pricing. After two hours, that was a lot of content. Enable fast mode at the start of a session, when the conversation is short, and the charge stays small.